A solo developer is building an iPhone app where music teachers hold lessons over embedded Zoom calls. She wants to learn, from Swift, whether Zoom's AI assistant is on and whether it offers a summary of the lesson.

The partner-built Zoom plugin for Claude, in Anthropic's knowledge-work-plugins repository, documents the steps in its AI Companion reference. In the Zoom Meeting SDK for iOS, the app imports `MobileRTC`, gets the meeting service from `MobileRTC.shared().getMeetingService()`, and calls `getInMeetingAICompanionController()` on it. The controller then answers `isAICompanionEnabled()`, `getAvailableFeatures()` (cast to `[MobileRTCAICompanionFeature]`) and `isFeatureAvailable(.smartSummary)`.

```swift
import MobileRTC

guard let meetingService = MobileRTC.shared().getMeetingService(),
      let aiController = meetingService.getInMeetingAICompanionController() else {
    return
}

let isEnabled = aiController.isAICompanionEnabled()

if let features = aiController.getAvailableFeatures() as? [MobileRTCAICompanionFeature] {
    for feature in features {
        print("Feature: \(feature.rawValue)")
    }
}

let hasSummary = aiController.isFeatureAvailable(.smartSummary)
```

`.smartSummary` refers to Smart Summary, the auto-generated meeting summary.